**I'm writing a `claude -p` script and only need Claude Code to follow a couple of extra rules. Should I write a whole new system prompt?**

There's no need. When Claude should stay a coding assistant and also follow your additions, use an append flag: `--append-system-prompt` for inline text or `--append-system-prompt-file` for a file. These fit per-invocation instructions, output formatting, and domain context for a `-p` script.

```bash
claude -p --append-system-prompt "Always use TypeScript" "explain this function"
```

Appending keeps Claude Code's default tool guidance, safety instructions, and coding conventions in place, which leaves you to supply only the parts that differ.